**So the work-product header goes on our internal notes but not on the letters to the requester? Checking before I use the dsar-response skill.**

That's right. The dsar-response skill in the privacy-legal plugin of Anthropic's claude-for-legal repository treats both Data Subject Access Request letters, the acknowledgment and the substantive response, as external deliverables without the work-product header. Accompanying internal notes, logs and exemption analyses are attorney work product, kept separate, with the header from the practice CLAUDE.md, which differs by user role. Both letters are drafts that a licensed attorney must review, edit and approve before they go out, because sending commits the controller to a position, may waive exemptions and may start a regulator's clock.